A Claude Code cloud session can end up with the files of a working tree but none of the git history when `claude --cloud` uploads the repository from macOS, Linux, or WSL. One case that produces this history-free snapshot is a clone created with `git clone --filter`, known as a partial clone. The snapshot upload works only on the condition that every tracked file is present locally in that clone.